Only the first step ever happens: an assistant that fills out seed orders in a farm co-op's desktop program clicks the quantity field, but the number never gets typed. The developer's code, running against Claude Opus 5.6, picks one tool call from each response and ignores the rest.

With the computer toolset (`computer_toolset_20260801`), the current form of computer use on the Claude API, a single turn often contains several calls. Each is a `tool_use` block whose `name` is the member tool, meaning the specific action, such as `screenshot`, `left_click`, `type` or `zoom`. Each also carries `"toolset_name": "computer"`. The identifying fields of one block look like this:

```json
{"name": "left_click", "toolset_name": "computer"}
```

The fix is to loop over every `tool_use` block with that `toolset_name`, choose the action from `name`, and return one `tool_result` per call.